**`Did you mean claude update?`**

`Did you mean claude update?` is the message Claude Code prints when a user types `claude udpate` in place of `claude update`. It is one instance of a general behavior in the Claude Code CLI: a mistyped subcommand produces a suggestion of the closest match, and the program then exits. No session is started.